**Q: If I disable Auto mode for everyone in Claude Desktop, do the provider review requests through our LLM gateway stop completely?**

Partly, unless you change a second setting. Setting `autoModeEnabled` (**Allow Auto mode**) to `false` makes Claude Desktop remove Auto mode from both tabs. After Claude Code's built-in safety check ends on February 16, 2027, on Claude Desktop 19.9903.1 or later, Code sessions stop asking the model provider to review Claude's actions once each user quits and reopens the app.

Sessions in the Claude tab stop sending the requests only if **Server-side Auto mode checks** (`inferenceGatewayAutoModeServerChecks`) is also off. To cover both tabs, set both keys to `false` and have users quit and reopen Claude Desktop. Devices that a Claude apps gateway configures can't turn that second setting off.